`ListAccountTelemetryDestinationWorkspaces` is the IAM action on Claude Platform on AWS (prefix `aws-external-anthropic`) that authorizes `GET /v1/organizations/telemetry_destinations/{id}/workspaces`, the list of a telemetry destination's workspaces. `AddTelemetryDestinationWorkspace` authorizes `POST`, and `RemoveTelemetryDestinationWorkspace` authorizes `DELETE`, on `/v1/organizations/telemetry_destinations/{id}/workspaces/{workspace_id}`. The add and remove actions apply to the workspace in the route, and only on a destination whose **Workspaces** option is **Selected**.